Developer API keys, the secrets made in the Claude Console so that code can call Claude, cover only part of authentication on Claude Platform. Other methods work without any key. Before going to `platform.claude.com/keys/api-keys` and clicking **Create key**, consider whether one of those keyless methods suits the project, because you might not need to create a key.